`client.messages.create` is the core function for making requests to Claude through Google Cloud's Vertex AI with the Anthropic Python SDK, where `client` is an `AnthropicVertex` instance. It requires three parameters. `model` is the name of the Claude model you want to use, `max_tokens` is a safety limit on response length, and `messages` is the conversation history you are sending to Claude.

```python
message = client.messages.create(
    model="claude-haiku-4-5@20251001",
    max_tokens=1000,
    messages=[
        {
            "role": "user",
            "content": "What is quantum computing? Answer in one sentence"
        }
    ]
)
```